The owner of a small hostel near the beach hears the same questions at breakfast. Guests ask whether the waves are worth it today, what the wind is doing, when the tide turns, and where a beginner can book a lesson. He wanted to put such questions to Claude and have the replies rest on actual forecasts.

The Supersurf plugin for Claude includes a component for this, `supersurf-forecast`. Its description tells Claude: "Answer where and when to surf, a spot's forecast and tides, and the surf schools near it, from Supersurf's forecasts." The last words name where the answers come from, which is Supersurf's own forecasts.

The description also says when the component applies. It is meant for use when the person asks where or when to surf, or how the waves or wind look at a spot. His guests' questions about waves and wind match that condition.